Setting up a padlet, a collaborative board on the Padlet platform, can involve sections, a layout, a wallpaper, and appearance settings. Its posts can then be added, edited, arranged, pinned, and sorted, and on a Freeform board one post can be joined to another with a drawn connection. A user can carry out all of these steps, starting with creating the board, in a conversation with Claude through the Padlet connector.